Pressing a button without a mouse in the Code Modernization plugin's live progress pane (early access) starts with handing the pane the keyboard, after which Tab and Enter do the work. The key sequence for that handover is `ctrl+x tab`; clicking a button works too. The digit hotkeys are a separate mechanism that belongs to the rule review deck, and they respond in the band above the prompt when the prompt is empty.